Getting a set of tests from failing to fully passing is a job that the financial operations company Ramp has automated. When tests fail, an AI assistant works out what went wrong, changes the code as needed and runs the tests again, continuing until all of them pass. According to Anthropic's customer story, the assistant doing this independently inside Ramp's test automation workflow is Claude Code.